A flashcard generator for biology students gets one improvement attempt per day. The ideas come quickly, but the eval script sends requests to Claude two at a time, a cautious setting left over from the first prototype.

The pace of eval hill-climbing (change the app, re-run a fixed eval, repeat) is gated on how fast each pass finishes, so that old setting is what limits the project. The runner's concurrency should be kept as high as the rate limit allows. One condition comes with it: retries must back off with jitter, meaning the waits lengthen and vary randomly. The developer confirms the retry logic does this, then raises concurrency up to the rate limit. Each round still runs every case at the chosen rep count, and the speedup comes from running them in parallel.